**Track-level tools in Viberate's Claude plugin: what are they called?**

Four tools in the Viberate music data plugin for Claude carry the `get_track_` prefix: `get_track_chart`, `get_track_details`, `get_track_metrics` and `get_track_spotify_playlists`. Each has a counterpart with a matching name among the plugin's artist tools, which include `get_artist_chart`, `get_artist_details`, `get_artist_metrics` and `get_artist_spotify_playlists`. The track group is half the size of the artist group, four tools against eight. Separately from these four, the plugin's Claude marketplace page lists `search_tracks` as one of its three search tools.